**Q: Which Claude plans let you set an internal help contact, and who has the rights to do it?**

The setting is available on Claude Team and Enterprise plans, and two roles can configure it: Primary Owners and Owners. You don't have to be the Primary Owner, because an Owner can also add the contact, change it, or remove it.

An internal help contact is the person or team in your organization that members go to about access, seats, and features the organization manages. Once it's saved, members see it in Settings > Account. If you hold neither role and want a contact listed, ask an Owner or your Primary Owner to set it up.